Kwame, an IT engineer at a logistics company, wants dispatchers to reach Google Drive, Slack, and an in-house tracking server from Claude Cowork without wiring up each service by hand. His laptop reaches the tracking server over the office network, yet Cowork can't.

A Claude plugin handles the first goal. Plugins can bundle connectors, which link Claude to services like Google Drive, Gmail, Slack, and DocuSign, so a workflow's services are set up without connecting each one.

The second problem comes from how Cowork routes traffic. In Cowork, connectors reach external services through Anthropic's cloud, not through the local network. A custom connector therefore has to point to a server that is reachable over the public internet from Anthropic's IP ranges. For servers behind a firewall or on a private network, Kwame should check Anthropic's network requirements for custom connectors.